**Q: Some of a client's Ramp bills never show up in Xero. Can the NumbersGame Ramp plugin tell me why?**

Yes. NumbersGame Ramp, a read-only Claude plugin for accounting firms, handles questions like "What hasn't reached the books yet, and why?" Claude returns the Ramp bills not yet synced to QuickBooks or Xero, each with its blocker, meaning the reason it is held up. The listing names four blockers:

- missing coding
- a pending approval
- a vendor not mapped
- entity Bill Pay accounts not set

The plugin reports the blocker but doesn't clear it, because it never changes anything in Ramp. Ramp's own accounting sync remains what moves bills to the books.